**Do less-reviewed Claude connectors get weaker tools?**

A user might expect a connector with lighter review from Anthropic to have less reach once it is connected to Claude. That is not how tool access works for Community connectors, the third-party connectors that Anthropic screens without an in-depth review. After connection, their tools match any other granted connector in capabilities and access. Because the label puts no restriction on those tools, users should connect only to developers they trust and read the requested permission scopes carefully during authentication.